Hand-assembling role ARNs from account numbers and name fragments keeps producing typos in a parcel-locker startup's customer records. Its developer looks for a dependable place where those values are already listed.

When a customer sets up its own bucket for Enterprise Frontier Safeguards (EFS) on Claude Platform, the Amazon S3 Terraform setup file declares eleven outputs. Three describe the storage: `BucketName`, `BucketRegion` (the region of both bucket and key) and `KeyArn` (the KMS key encrypting the bucket). Seven give one role ARN each: `IngestRoleArn`, `ReadRoleArn`, `MaintenanceRoleArn`, `MediaErasureRoleArn`, `VerifyRoleArn`, `TranscriptsRoleArn` and `ReviewRoleArn`. The last, `TemplateVersion`, reports the file's version. One of them reads:

```hcl
output "VerifyRoleArn" {
  description = "The verifier role."
  value       = aws_iam_role.anthropic["verify"].arn
}
```

This list reflects the published copy, which is for review only. The customer runs only the file from the **Connect storage** dialog box.